**Q: In my Claude Code `marketplace.json`, I want a plugin entry that clones a git repo, so the type is `git`, yes? And `url` is for direct file links?**

That holds for marketplace sources but not for plugin sources. A marketplace source locates the `marketplace.json` itself, while a plugin source locates one plugin listed in it, and the type names differ between them.

As a plugin source, `git` doesn't exist. The type you want is `url`, which there means a git repository to clone, with the fields `url`, `ref`, and `sha`.

As a marketplace source, `url` means a direct link to a `marketplace.json` file and takes `url`, `headers`, and `headersHelper` (the last requires Claude Code v2.1.238 or later). Cloning a repository there uses `git`, with `url`, `ref`, `path`, and `sparsePaths`.